**The Paperform plugin for Claude: an overview**

Paperform is a plugin listed in the Claude marketplace, at claude.com/marketplace/plugins/paperform. According to its listing, the plugin lets users create forms, take payments and bookings, get documents signed, automate what happens next and analyse the responses.

The plugin has two kinds of component. The first is a connector, also named Paperform, which connects to api.paperform.app. The second is a set of seven skills, each a named capability for one kind of task with a description of when to use it:

- build-a-form
- build-a-workflow
- client-onboarding
- document-to-form
- event-registration-with-payment
- send-for-signature
- summarise-responses

Two of these skills mark the start and the end of a form's working life. At the start is build-a-form, which takes a description and builds a new Paperform form from it. The skill then refines the form, publishes it after confirmation and shares the live link. Requests such as "make me a form" or "build a survey" are what it is meant for.

Once people have filled the form in, summarise-responses applies. It finds the form's submissions, filters them, for example by date, and summarises what respondents said. The listing specifies that its counts are taken only from the data. A request such as "summarise responses" calls for this skill.

Between them, these two skills match the first and last abilities that the listing names: creating forms and analysing the responses.